An indie studio decided in autumn 2025 to port its farming game to a new engine. The plan called for an agent that would read the old scripts, rewrite them, run the test suite, and fix what broke over many steps. The lead developer had to pick a Claude model for it.

Claude Sonnet 4.5, launched on September 29, 2025, matched the brief. Anthropic described it at launch as its best model for complex agents and coding, with the highest intelligence across most tasks. A multi-step porting agent is both a complex agent and a coding job, the two uses the launch singled out.

The description belongs to that date. Later launches included Claude Opus 4.5 on November 24, 2025, and Claude Sonnet 4.6 on February 17, 2026, so a fresh choice starts from the Models overview page.